**Connector tiers compared by how they fail, in Claude for Manufacturing**

The custom-connector skill in Anthropic's Claude for Manufacturing plugin classifies connectors, the links between a plant's systems and the plugin's skills, by numbered tier. Its reference file on credentials and failure modes lists how connectors of each tier break down.

| Tier | Failure | Detail |
|---|---|---|
| 1, 2, 3 | Token expiry | The renewal path should be named. |
| 1, 2, 3 | Vendor API version changes | They arrive with no warning, and the surface needs re-testing when they do. |
| 3 | Rate limits | They are hit under real load rather than in testing. |
| 4 | Schema drift | A vendor upgrade alters the underlying table without an error, and the view returns the wrong thing or nothing. |
| 5 | Task limits and cost | The plan tier caps tasks, and per-task cost scales with volume nobody budgeted for. |
| 7 | An export stops landing | It happens silently, with no error anywhere. |

Tier 3 appears in more rows than any other. It shares token expiry and API version changes with tiers 1 and 2, and adds rate limits of its own. Tier 5 is the one tier whose entry concerns plan limits and money.

Tiers 4 and 7 are both described as failing without an error. For tier 7, the plugin has a specific countermeasure: the freshness check in its `data-consolidate` skill exists for exactly the case where an export quietly stops arriving.

Behind the table lies a principle that the skill states directly: "A connector that fails silently is worse than no connector." When no connector exists, the gap is obvious. A connector that has failed silently keeps producing confident, wrong output that looks exactly like the product of a working connection.